Elena is the only developer at a community theatre's ticketing project, and she wants Claude agents to check her pull requests inside GitHub Actions. The pull request review crew from anthropics/claude-quickstarts does that, and installing it takes three steps.

1. Copy the folder `pr-review-crew/` from claude-quickstarts into the repository as `tools/pr-crew/`, leaving out `tinyshop/` and `tests/`.
2. Copy `ci/review.yml` to `.github/workflows/review.yml`.
3. Add the Anthropic API key as the repository secret `ANTHROPIC_API_KEY`.

The two folders are left out for a practical reason. If Elena copied `tinyshop/` and `tests/` along with the rest, her own pytest run would collect their tests together with hers. The crew's CI README also advises trying the setup on a scratch repository first.